Swapping one bucket for another is possible, and so is giving up the bucket altogether, though the latter takes a Claude Platform workspace off Enterprise Frontier Safeguards (EFS, in beta). That bucket should serve a single Anthropic organization. Using it requires turning Anthropic Human Review off, so the company's own people must review Safety Cases, and it may enable Access Transparency (a record of Anthropic personnel access to covered data) with no way back. The arrangement is called customer-owned storage.